**Q: I'm in sales and I've never written a database query in my life. How would I even ask Coefficient SuperAgent for something?**

You ask in plain language. The example on the Claude marketplace listing for Coefficient SuperAgent is "What was new pipeline by region last quarter?", which is an ordinary question typed the way you would put it to a colleague. The listing says SuperAgent answers such questions the way your company's data team would, "with the lineage to prove it." The lineage is the trail behind an answer: SuperAgent shows which source data it queried and which filters and calculations it applied to reach the result.